`telemetry.forward_to` in `gateway.yaml` names the destinations to which a Claude apps gateway forwards OTLP telemetry. When both it and `listen.public_url` (the gateway's public URL) are set, the bootstrap response sent to Claude Desktop includes an OTLP endpoint pointing at the gateway itself, along with the signed-in user's identity attributes. The gateway relays whatever exports arrive at that endpoint to the `forward_to` destinations.